**Relative paths from a WorktreeCreate hook**

A WorktreeCreate hook, which builds an isolated working copy for Claude Code, may return a relative path. Claude Code resolves it against the directory the hook ran in and collapses any `.` or `..` segments along the way. The result then has to be a directory that Claude Code can enter. If it isn't, the session prints an error that names the path and exits with code 1.